Clustering and visualizing single cells after scVI training relies on the model's latent representation. In `scrna_integration.md`, from the scvi-tools skill of the bio-research plugin, scanpy's neighbor search is pointed at it through `use_rep`, and UMAP and Leiden clustering follow:

```python
sc.pp.neighbors(adata, use_rep="X_scVI", n_neighbors=15)
sc.tl.umap(adata)
sc.tl.leiden(adata, resolution=1.0)
```

The resulting UMAP is colored by batch and Leiden cluster to show the integration. The `X_scVI` entry has to exist first, and it is filled by `adata.obsm["X_scVI"] = model.get_latent_representation()`.